**"Agent loop" in the Claude Agent SDK: what is it?**

The agent loop is how Claude plans, calls tools, and decides when a task is done. Those tools do things like read files, run commands, or edit code. The Agent SDK, which you program in Python or TypeScript, gives you the same loop that powers Claude Code.

Compare that with the Client SDK, which calls the Claude API directly: there you write the tool loop yourself or let its beta tool runner drive it. To drive Claude Code's agent loop from a language other than Python or TypeScript, run the Claude Code CLI as a subprocess with the `-p` flag and `--output-format json`.